**Q: I came across a folder called phase-3-verify in Anthropic's cwc-workshops repo. What is it, and is it something I can send pull requests to?**

That folder, `how-we-claude-code/phase-3-verify` in the GitHub repository anthropics/cwc-workshops, holds Verifiable React, the third phase of the "How We Claude Code" workshop sample. It is a small todo app built with Vite and React. The app is organized around one idea: every piece of it should be trivially verifiable by an AI agent at runtime, and not just by a human reading the code or by a test suite running offline.

Pull requests are not an option. The How We Claude Code workshop sample is marked as not maintained and not accepting contributions, so it is something to read and run.